A client developer is surprised when an ordinary `tools/call` returns a handle to poll instead of an answer. She had declared support for the MCP Tasks Extension but had not asked for background handling on that call, and she suspects a server bug.

The behavior is intended. SEP-2663 (Final status, created 2026-04-27) allows unsolicited tasks in addition to immediate results: the client signals support in its per-request capabilities, and the server decides per request whether to create a task. This promotes tasks to a first-class concept intended for all persistent operations, as opposed to a parallel and somewhat specialized one.

The authors cited MCP's move away from stateful protocol interactions, the experimental state of tasks at the time, and the aim of reducing the specification's overall complexity. She updates her client to handle both a regular result and `resultType: "task"`, and verifies against the current specification, which is authoritative.